**Your custom tool finished too late**

Your code is still working on a custom tool call when the server closes it, and you send the answer anyway. In Claude Managed Agents (beta) with async tools, that answer changes nothing about the call. You might see the thread turn `running` and return to idle, which is possible even for a closed call. The record of the close is an error result that the server wrote on its own: a `user.custom_tool_result` event whose `is_error` field is `true` (`isError` in Java and PHP, `IsError` in C# and Go).